An `ant auth login` profile is shared beyond the Anthropic CLI (`ant`) that created it. Later `ant` commands use it automatically, and so do Claude API SDK calls: a bare `Anthropic()` client needs no credential passed in. Claude Code and the Claude Agent SDK follow the same profile resolution, with one exception, which applies when `CLAUDE_CONFIG_DIR` is set and that directory holds its own profile (named `claude-code-` plus eight characters). Scripts that read `ANTHROPIC_API_KEY` directly are not covered by the login.